The `SessionStore` reference adapters in the Claude Agent SDK for Python (`claude-agent-sdk`) are example implementations of the SDK's `SessionStore` protocol, the interface for storing session transcripts. There are three, for S3, Redis and Postgres, and they sit in the repository's `examples/session_stores/` directory. They exist to validate the interface: they are not packaged and are not maintained as production code. Using one takes three steps. Copy the adapter into your project, install the backend client yourself, and check the copy with the `run_session_store_conformance` harness.